The header `anthropic-beta: ce-connectors-2026-09-16` is required on every request to List Connectors, the Claude Connectors API endpoint at `GET /v1/organizations/connectors` that lists an organization's remote MCP servers. Leaving it off produces a `404`, exactly as if the endpoint did not exist. The API is in beta and serves Claude Enterprise organizations only.

```bash
curl https://api.anthropic.com/v1/organizations/connectors \
    -H 'anthropic-version: 2026-10-21' \
    -H 'anthropic-beta: ce-connectors-2026-09-16' \
    -H "Authorization: Bearer $ANTHROPIC_API_KEY"
```